**The `manifestDeps` relevance signal**

`manifestDeps` is a field of `relevance.signals` in a Claude Code plugin's `marketplace.json` entry. It matches dependencies declared in package manifests that Claude has read this session, so Claude Code can suggest the plugin. Each entry has the shape `{ "file": "...", "pattern": "..." }`, and both values are regular expressions. It allows 10 entries with each value at most 256 characters. Manifest files larger than 512 KB are skipped. In this example, `<SDK_PACKAGE>` stands for your npm package name:

```json
"manifestDeps": [
  {
    "file": "[/\\\\]package\\.json$",
    "pattern": "\"<SDK_PACKAGE>\"\\s*:"
  }
]
```